Finding out who did something in a Claude organization, and when, takes a record of the individual event. An aggregated usage or cost figure, which is what the Claude Enterprise Analytics API and the Claude Code Analytics API report, answers a different kind of question. Security, legal, and compliance teams that work event by event are served by Anthropic's Compliance API, whose endpoints live under `/v1/compliance/*`.